Halfway through connecting a wedding-venue directory's inquiry responder to Claude, the developer notices that settings such as `jwt_issuer` don't exist in the company's identity product, which implements the SPIFFE workload identity standard but isn't SPIRE.

Only the issuer-side setup differs. For Workload Identity Federation with a SPIFFE issuer other than SPIRE, two things are configured by following that vendor's own documentation: the OIDC discovery endpoint, and how the workload retrieves its JWT-SVID, the signed token that carries its identity.

The `sub` claim (the SPIFFE ID) and the `aud` claim (supplied by the caller at fetch time) are the same across implementations. The developer must also make the product populate `iss` and `iat`, which Anthropic requires and the JWT-SVID spec leaves optional.

After that, configuring Anthropic, acquiring and using the token for the Claude API, and scoping the federation rule proceed unchanged.